**Commands in the Claude Agent SDK**

A command, in the Claude Agent SDK, is anything you run by sending `/<name>` in a prompt. Commands come in four kinds, which differ in what backs them. Built-in commands such as `/compact` execute logic coded into the Claude Code process that the SDK runs. Bundled skills such as `/code-review` are prompt artifacts included with Claude Code. Your own skills are prompt artifacts you author, each a directory holding a `SKILL.md` file. Custom command files, an older artifact form, are the fourth kind.